**Q: What goes in `role_arn` for the Claude apps gateway, and what should that role be allowed to do?**

`role_arn`, inside the `assume_role` block of an Amazon Bedrock upstream, is the IAM role the gateway assumes. Write it as an ARN beginning with `arn:aws:iam::` or `arn:aws-us-gov:iam::`:

```yaml
    assume_role:
      role_arn: arn:aws:iam::222222222222:role/claude-gateway-bedrock
```

Because this role's credentials sign the upstream's Bedrock requests, the Bedrock permissions belong on it. Grant the ones the upstream needs, and include `bedrock:CountTokens`. If the upstream also sets a `guardrail` block, add `bedrock:ApplyGuardrail`. The `assume_role` key requires a gateway running Claude Code v2.1.281 or later; an earlier gateway refuses to start when it finds the key.